Three complaints about a university housing office's Claude chatbot land on one developer's desk: some answers are wrong, replies take too long, and API spending keeps rising. The bot loads handbooks for every residence hall into each prompt. She expects that fixing any one complaint will worsen the other two.

One technique addresses all three. Retrieval Augmented Generation (RAG) converts information into vector representations with an embedding model and retrieves only what is relevant to the current query. Implementing RAG for customer support use cases with Claude has been shown to increase accuracy, reduce response times and reduce API costs.

That finding applies to systems with extensive context requirements, which describes a bot carrying a shelf of handbooks. With RAG in place, a student's question about one hall's move-in dates brings that material into the prompt and leaves the other handbooks out.